**Remove this scope** has a side effect in Claude Tag, the Claude app that works in Slack channels, when Claude has been turned off by default on the **Slack** page. Besides deleting the channel's transcripts and memory, it turns Claude off in that channel, because the channel then inherits the off setting. To bring Claude back later, set the channel up again on the **Channels** tab and turn on its **Enable Claude Tag in this channel** switch.